**Fixed one upstream, and now a server on 192.168.x that always worked is unreachable through our MCP tunnel. All I changed was the allowlist, which has a single entry. What happened?**

Your single entry became the whole allowlist. On Claude Platform MCP tunnels (research preview), the proxy's `upstream.allowed_ips` overrides the built-in default, so writing only the new CIDR removed `10.0.0.0/8`, `172.16.0.0/12` and `192.168.0.0/16` from the addresses the proxy may dial. The 192.168.x server is no longer covered by anything.

Edit `config/mcp-proxy.yaml` and add `192.168.0.0/16` beside your new range. Then go through the remaining routes: every private range an upstream MCP server still uses must be spelled out in the list, because none of them carries over implicitly.